Setting up a new laptop, a freelance web developer wants Claude Code's quicker responses written into her configuration so that she doesn't have to switch them on by hand. She alternates between Claude Opus 5.5 and Claude Fable 5.2.

Fast mode, the configuration that makes supported models up to 2.5x faster at a higher cost per token, can be turned on from the Claude Code user settings file:

```json
{"fastMode": true}
```

The setting works on a model that supports fast mode, such as Opus 5.5 on the Anthropic API. Fable 5.2 is the exception. On Fable 5.2, `"fastMode": true` alone has no effect until she runs `/fast` while using Fable 5.2. If she edits the file, selects Fable 5.2 and sees no change, running `/fast` on that model is the missing step. On Google Cloud, the `fastMode` setting works differently.